**Q: Which tool names in the Archera connector for Claude deal with commitment plans?**

The Archera connector, which lets Claude users build, compare, edit and apply cloud commitment plans for AWS, Azure and Google Cloud, lists these twelve plan tools in the Claude marketplace:

```
apply_commitment_plan
copy_commitment_plan
commitment_plan_comparison
commitment_plan_details
commitment_plan_line_items
commitment_plan_recommended
commitment_plan_renewal_commitments
commitment_plan_template_details
commitment_plans_default
commitment_plan_covered_resources
commitment_plan_covered_resources_attributes
commitment_plan_covered_resources_summary
```

Most of the names begin with `commitment_plan_`. Three do not follow that prefix: `apply_commitment_plan` and `copy_commitment_plan` start with a verb, and `commitment_plans_default` uses the plural "plans."